**Local session transcripts in Claude Code 2.1.300**

Local session transcripts in Claude Code began recording more with version 2.1.300, released October 14, 2026. For each API request, they also store the system prompt, the tools and the parameters. The stated purpose was that a transcript you choose to share can reproduce a request exactly. These three items were added on top of what transcripts already recorded.